A faceted shared key in the `k12-lesson-plan-creation` skill's `lesson.json`, shaped `{teacher: …, student: …, stimulus: [blocks]}`, renders in three steps on a teacher page. Any `stimulus` blocks come first, then the teacher facet as plain script, then the student facet as one "Students see" line. A teacher facet written as a list of strings renders one move per line, the glanceable form for any script with more than two moves. Since the student text prints right beside it, the script points to that text rather than quoting it again.